**Streaming tool calls with the Claude Messages API**

Tool call streaming extends Messages API streaming beyond text replies. When an app gives Claude tools, the tool calls can be streamed too. The lesson "Streaming tool calls: No more frozen spinners," part of the course Tool use with the Messages API, shows how. The method of resuming an interrupted stream from saved text does not carry over, since it works for text only, on Claude 4.6 and later models.